Before a client meeting, an energy consultant has pulled figures from her Rystad Energy subscription into a chat with Claude. Raw rows are not enough for the discussion: she wants to understand what they show, set one result against another, and have a visual to look at.

She got the figures through Rystad Energy - Ask Data, a Claude marketplace plugin that connects Claude to Rystad's data cubes, the company's proprietary datasets such as UCube and PowerCube. Beyond retrieving numbers, the plugin lets Claude explain, compare and chart the results in the conversation. The consultant can therefore ask Claude to walk through a query's results, to compare two sets of results, or to chart them, all in the same chat where the queries ran.